**How to make a first Claude API call from Java**

The Anthropic Java SDK sends a Messages API request in three moves: create a client, build the parameters, and pass them to the client. The project needs JDK 25 or later and either Gradle or Maven on the `PATH`.

Save this program as `QuickStart.java` in the Java source directory, usually `src/main/java/`:

```java
import com.anthropic.client.okhttp.AnthropicOkHttpClient;
import com.anthropic.models.messages.Message;
import com.anthropic.models.messages.MessageCreateParams;
import com.anthropic.models.messages.Model;

static void main() {
    var client = AnthropicOkHttpClient.fromEnv();

    var params = MessageCreateParams.builder()
        .model(Model.CLAUDE_OPUS_5_6)
        .maxTokens(1000)
        .addUserMessage("What should I search for to find the latest developments in renewable energy?")
        .build();

    Message message = client.messages().create(params);
    for (var block : message.content()) {
        block.text().ifPresent(textBlock -> IO.println(textBlock.text()));
    }
}
```

Two packages supply the imports. `AnthropicOkHttpClient` lives in `com.anthropic.client.okhttp`, and its `fromEnv()` method returns the client. `Message`, `MessageCreateParams` and `Model` all belong to `com.anthropic.models.messages`.

The builder collects the model, the token limit and the user's question, and `build()` finishes it. Calling `client.messages().create(params)` sends the request and returns a `Message`.

That message holds its reply as a series of content blocks, which `message.content()` returns. Each block has a `text()` accessor whose result is optional, so `ifPresent` runs the print statement only for blocks that carry text.

The entry point is a top-level `static void main()` with no class declaration around it. Start the program with the command that matches your build tool. For Gradle:

```bash
gradle run
```

For Maven:

```bash
mvn compile exec:java -Dexec.mainClass=QuickStart
```